**Why new sign-ins fail while existing sessions can continue**

If developers who are already signed in can go on using Claude Code but nobody new can sign in to a Claude apps gateway, the pattern matches a Postgres outage. Signing in relies on the device flow and its rate-limit counters, both kept in the database, so it stays broken until recovery. An existing session needs no database: the gateway checks its bearer token locally against the JWT secret and refreshes it without the store. The caveat is readiness handling, since the orchestrator decides whether traffic still reaches the gateway's replicas while Postgres is down.